Stocks, exchange-traded funds, cryptocurrencies, currency markets and commodities all fall within the data of one plugin in the Claude marketplace. The same plugin also includes SEC filings and economic indicators, along with further areas its listing does not spell out. Its name is FMP, and it offers this coverage as both real-time and historical data.